A doctoral student in education is collecting published work on AI helpers used in real, large programming classes, not lab trials. She needs a venue, a course and a class size.

One entry is a paper that Yoonseok Yang, co-founder of Pensive, published with UC Berkeley researchers at SIGCSE 2025, which Pensive's Claude case study calls a top conference in CS (computer science) Education. The paper presents results from deploying the Pensive AI TA, the company's AI Teaching Assistant, in a CS1 course at UC Berkeley with 800 students. Yang summarized the outcome this way: “Pensive significantly increased student satisfaction, collaboration, and question volume.” In her notes she records that summary as Yang's own description of the results. Pensive builds its teaching assistant with Claude.